`get_recording_resource` is a Zoom MCP tool that sometimes cannot find its target. For that case, the troubleshooting guide in the partner-built Zoom plugin for Claude advises calling `recordings_list` first and then using the identifier that the live listing returns. It also warns against assuming that a scheduled meeting number is the same identifier that the recording flow uses.